Claude Haiku 5.5 has thinking on by default in the Claude API, and adaptive thinking is the only mode it offers. No `thinking` parameter is needed to get it. The fixed-budget style used with older Claude models is unavailable: a request to Claude Haiku 5.5 that carries `budget_tokens`, as in the Python argument below, is rejected.

```python
thinking={"type": "enabled", "budget_tokens": 2048}  # 400 on Claude Haiku 5.5
```